The Claude Messages API error `` `tool_result` blocks must come before other content `` can't be avoided by moving text or an image into a separate `user` message directly ahead of a late result. A late result, in async tools, is a `tool_result` that follows an earlier result of the same call. Because the API merges consecutive `user` messages, content in the preceding message still counts as coming before that result.